**Forced status messages give way to progress updates**

Forced status messages should be swapped for progress updates during a move to Claude Opus 5.6. This Messages API migration step is listed for three starting models: Claude Opus 4.6, Claude Opus 4.5 and Claude Opus 4.1. If the swap changes the `system` or `tools` part of your request, apply it in new conversations. Applying such a change in a running conversation might require dropping the failing blocks.